**If I set `CLAUDE_CODE_PLUGIN_DIRS` and also pass `--plugin-dir`, the flag overrides the variable, right?**

No, neither one replaces the other. Claude Code loads the plugins listed in the `CLAUDE_CODE_PLUGIN_DIRS` environment variable in addition to whatever you pass with `--plugin-dir`, so the session gets both sets.

Each absolute path in the variable is handled exactly as a `--plugin-dir` path is: the plugin loads for that one session, without being installed. Suppose the variable lists one plugin and you start Claude Code like this:

```bash
claude --plugin-dir ./my-first-plugin
```

That session has `my-first-plugin` plus the plugin from the variable. The variable needs Claude Code v2.1.280 or later, project and local settings can't set it, and managed settings can turn off both the variable and the flag.